After a successful trial on her own machine, Ingrid, a university department's IT coordinator, is about to export her working settings and push them to three hundred staff laptops. Her trial used a single pasted key.

She should change the credential first. In Claude Desktop on 3P (Claude Desktop with a third-party inference provider) connected to Claude Platform on AWS, a configuration whose **Credential kind** is **Static API key** stores the key in plain text inside the exported file. Deploying that file copies the key onto every laptop that receives it.

For a rollout to many devices there are two better options. With AWS sign-in, staff authenticate through IAM Identity Center and their own AWS credentials sign each request, so no key is shared. Alternatively, Ingrid can choose **Helper script** and supply a script on each device that prints a short-term key.